Family historians use a genealogy assistant that looks up transcribed parish records and forum posts. Its developer wants Claude to weigh those findings heavily, so he plans to copy each lookup result into a `role: "system"` message in the Messages API conversation.

This is a misuse of mid-conversation system messages, which exist to deliver the operator's own instructions partway through a conversation. Claude models that support the feature, such as Claude Opus 5, treat system content as operator instructions and follow it. A forum post placed there would gain operator-level authority, along with any commands someone wrote into it.

Text from outside the conversation, including raw tool output, retrieved documents and web content, must not go directly in a system message. The records and posts belong in `tool_result` blocks, and the developer should continue to follow the mitigations for jailbreaks and prompt injections.